Kwame has a subagent called `code-reviewer` and wants his background Claude Code sessions to run as that agent. One day he mistyped the name when launching with `claude --bg`, and the session carried on with the default agent.

Two releases are relevant. In Claude Code v2.1.157, `claude agents`, the command that opens agent view (a research-preview screen for dispatching and watching background sessions), began accepting `--agent`, and dispatched sessions began honoring the `agent` setting:

```bash
claude agents --agent code-reviewer
```

His typo problem was addressed in v2.1.191. From that version, `claude --bg` with an `--agent` name matching none of your subagents failed the launch. The session exited immediately with an `--agent '<name>' not found` error instead of running with the default agent.